`BetaManagedAgentsSessionErrorEvent` reports an error in a Claude Managed Agents (beta) session stream. In C#, `error.Error.Type.Raw()` gives its type as a string. The event is something to log, and it is no reason to leave the read loop: should the session give up, an idle or terminated status event comes after it.

```csharp
// inside switch (e.Value)
case BetaManagedAgentsSessionErrorEvent error:
    Console.Error.WriteLine($"Session error: {error.Error.Type.Raw()}");
    break;
```